The sweep is the opening move of the gap inventory prompt in Anthropic's Claude Code Migration Kit. Claude is told to enumerate every site where the gap appears, the gap being whatever the target language demands that the original language left in developers' heads. The enumeration is done "by grep and script, not judgment," and the resulting list is written to a file along with a count. That list then defines done: the inventory is complete when every site on it has a row, and no sooner.